**Results of the simple classifier**

The simple classifier in the Claude Cookbook classification guide uses a prompt alone, with no retrieved examples, on Claude Haiku 5.5. It scored 74% accuracy on 68 insurance support test tickets spread over 10 categories, far above random guessing, which is expected to reach roughly 10%. Weak spots remained. Recall on General Inquiries was 0.00, and Billing Inquiries had 0.50 for both precision and recall. This confusion between similar categories suggests that Claude needs more context to draw finer distinctions.